# Case notes: an inventory assistant that read too much

A warehouse assistant on the Claude API answers questions about stock. Each request originally carried four things: a general prompt covering several departments, a high-resolution shelf photo, a long supplier manual and a full stock spreadsheet pasted as text. Staff complained about the pause before an answer began, which is time to first token (TTFT). Because every uncached input token raises TTFT on each call that sends it, the team went through the four items one at a time.

- **General prompt.** Passages about other departments served no purpose for stock questions, so they became candidates for removal.
- **Shelf photo.** The task was counting boxes. The team tried sending the image at the resolution that counting needs.
- **Supplier manual.** A lookup tool that returns only the requested page, or only certain fields, keeps the rest of a long document out of Claude's context.
- **Spreadsheet.** For tabular data, code execution lets Claude query the file in a sandbox, so the rows need not sit in the prompt.

None of the four was accepted on reasoning alone. A change of this kind can add a call or add tokens in another place, and the model may use turns to fetch what it previously had inline. A question that needs three pages of the manual, for example, may now involve extra lookups. The team therefore ran each candidate separately on its eval, a fixed set of stock questions with known answers, and let those results decide what to keep.